A company with one Maven service and one Gradle service wants both to send requests to Claude. The two builds declare an identical library in different syntax: an XML dependency element for the Maven project, a single Kotlin line for the Gradle project. In each case the group is `com.anthropic`, the version is `3.27.0`, and the artifact is `anthropic-java`, which is the Anthropic Java SDK.

```xml
<dependency>
    <groupId>com.anthropic</groupId>
    <artifactId>anthropic-java</artifactId>
    <version>3.27.0</version>
</dependency>
```

```kotlin
implementation("com.anthropic:anthropic-java:3.27.0")
```